"What exactly can Claude's side do with our key, and when?" the founder of a podcast-cover art service asks her only engineer.

The answer about cryptographic calls is one statement in the sample key policy for customer-managed encryption keys (CMEK) on Claude Platform on AWS:

```json
{
  "Sid": "AllowClaudePlatformOnAWSCrypto",
  "Effect": "Allow",
  "Principal": {
    "Service": "aws-external-anthropic.amazonaws.com"
  },
  "Action": ["kms:Encrypt", "kms:Decrypt", "kms:GenerateDataKey"],
  "Resource": "*",
  "Condition": {
    "StringEquals": {
      "kms:EncryptionContext:anthropic:compartment_uuid": ["<COMPARTMENT_UUID>"]
    },
    "ArnLike": {
      "aws:SourceArn": "arn:aws:aws-external-anthropic:*:<AWS_ACCOUNT_ID>:workspace/*"
    }
  }
}
```

It allows three actions under two conditions. `StringEquals` holds an array of workspace compartment IDs and limits encryption and decryption to those workspaces. `ArnLike` limits the service principal to workspaces in the AWS account that hosts the organization. The engineer replaces `<COMPARTMENT_UUID>` with the workspace's compartment ID and `<AWS_ACCOUNT_ID>` with the hosting account's ID.